Before a workshop, an instructor named Farah needs sample material for teaching automated policy checks. She wants several kinds of content, trustworthy labels and no real brands on her slides.

Anthropic's "Content policy enforcement with Claude" cookbook works three domains end to end:

- `data/ad_creatives/` is the worked example, built around ad creatives.
- `data/product_listings/` holds marketplace listings covering counterfeits, medical claims, off-platform payment and seller-tier rules.
- `data/ugc/` holds comments and reviews covering harassment, PII and spam.

All companies and brands in the data are made up, and the creative images are generated with Pillow. For those reasons the cookbook says that the ground-truth labels, meaning the correct answers for each sample, are correct by construction and that nothing in the data resembles a real advertiser.